**What's the environment variable for `agent_identity.direct.audiences`? I've configured most of our self-hosted Claude Managed Agents server through `CMA_` variables and can't find this one.**

There isn't one. `agent_identity.direct.audiences` can be set only in the server's YAML settings file. With Docker Compose that file is `compose.config.yaml`, and on Kubernetes it is the `server.config` value of the server Helm chart.

The setting names the receivers that are allowed to get an agent token, and it has no default. Every entry in the list carries two fields:

* `audience` is a URL for the receiver.
* `urls` holds the URL prefixes of the MCP servers that belong to that receiver.

After you edit the file, restart your servers and check that they started.